Dmitri is migrating a large monorepo with Claude Code. He hands each package to a helper that works on that piece of the job, but some packages are big enough that the helper would do better splitting its own work again. He has been flattening everything into one long list of tasks launched from the main session.

Those helpers are sub-agents, agents that a Claude Code session spawns to take on part of the work. Claude Code 2.1.172, released June 10, 2026, let sub-agents spawn their own sub-agents. The nesting has a limit: it goes up to 5 levels deep.

Dmitri can therefore ask for one sub-agent per package and let each one delegate its modules further down, as long as his plan fits within five levels. He confirms with `claude --version` that his install has reached 2.1.172.